# Two MCP tunnel CA replacements compared

A Claude Enterprise MCP tunnel's certificate authority (CA) is replaced differently depending on what was supplied at deployment. These questions compare the case of no certificate, where setup created the CA, with the case of a supplied CA and key.

**Which `ca.crt` does the check use when setup created the CA?** It uses the stored one. On Helm, the first command below extracts it, overwriting any local `ca.crt`, and the `&&` chain restarts the deployment only on success:

```bash
kubectl -n mcp-tunnel get secret mcp-tunnel -o jsonpath='{.data.ca\.crt}' | base64 -d > ca.crt
kubectl -n mcp-tunnel get secret mcp-tunnel -o jsonpath='{.data.tls\.crt}' | base64 -d |
  openssl verify -no-CApath -no-CAstore -CAfile ca.crt &&
  kubectl -n mcp-tunnel rollout restart deployment/mcp-tunnel &&
  kubectl -n mcp-tunnel rollout status deployment/mcp-tunnel
```

Docker Compose reads both files from `data/`:

```bash
sudo openssl verify -no-CApath -no-CAstore -CAfile data/ca.crt data/tls.crt
```

Proceed only on `OK`. Otherwise revoke nothing.

**What is the sequence for a supplied CA?** Record the old fingerprint, create the new CA, add it with an Owner, and issue a server certificate. Check that certificate, restart or reload the proxy, and move the new `ca.key` to the secrets manager. A tool-call test follows, and revoking the old CA comes after it.

**When is that restart complete on Helm?** After the check passes, run `kubectl -n mcp-tunnel rollout restart deployment/mcp-tunnel` in each cluster. It is complete when the rollout ends and `kubectl -n mcp-tunnel get pods -l app.kubernetes.io/component=gateway` shows no old pod.

**What happens to setup tokens?** The setup-created procedure needs one from an Owner, and you keep it until the tool-call test passes. An Owner then revokes every token obtained for the replacement that isn't already revoked, under **Setup tokens**. Helm operators also delete any `tunnel-setup` Secret.